**Annotated log: one AWS account link in Anthropic's Verification Portal, up to the access grant**

Dele holds the Anthropic role for linking. Marit administers the AWS account. The notes explain why each entry went the way it did.

**10:05.** Dele confirms that Marit is available.
*Note:* Linking an AWS account needs an account admin on the AWS side, because a short setup has to run in that account.

**10:12.** Dele opens https://portal.anthropic.com/linked-accounts, clicks **Link account**, selects AWS and types the account ID.
*Note:* For AWS, the form takes the 12-digit account ID.

**10:14.** After **Next**, the portal asks **Which kind of AWS account is this?** Dele answers and gets the setup for that account.

**10:16.** Dele clicks **Or use the AWS CLI**, copies the commands and sends them to Marit.
*Note:* That link is how the commands become visible for AWS when the person linking is not the cloud admin.

**10:31.** Marit asks what the commands create, and whether she may rename the role to fit the team's naming scheme.
*Note:* The setup gives Anthropic a role named `AnthropicVerification`. Reading its own definition is the role's only permission. The name stays, since verification checks for exactly the setup that the portal shows.

**10:40.** Marit checks that her session is in the same account whose ID Dele entered, then runs the commands unchanged.

**10:44.** Marit reports that the setup finished, and Dele clicks **I've granted access**. The next stage of the link is verification.